With PDF support, a Claude Platform feature, the PDFs that a developer provides become something Claude can answer questions about. The questions are not limited to the written words: any text, picture, chart, or table in the file is a valid subject. Four sample uses show the range. Claude can analyze financial reports, including their charts and tables. It can extract key information from legal documents. It can help translate a document. It can also convert the information in a document into a structured format.